A developer writing a greenhouse-monitoring service in Python has opened a route from Claude to a sensor server on the farm's private network. He has the server's address and now wants to know what else his request must carry.

His route is an MCP tunnel on Claude Platform, a research preview feature that connects a workspace to private Model Context Protocol (MCP) servers. Calling it from the Messages API requires a beta header. Any one of three values works: `mcp-client-2026-11-21`, `mcp-client-2026-09-15` or `mcp-client-2025-11-20`. In the Python SDK, the value goes in `betas`, and the request is made in the tunnel's workspace:

```python
client = anthropic.Anthropic()

response = client.beta.messages.create(
    model="claude-opus-5-6",
    max_tokens=1000,
    messages=[{"role": "user", "content": "Report the current humidity."}],
    mcp_servers=[
        {
            "type": "url",
            "url": "https://sensors.YOUR_TUNNEL_DOMAIN_HERE/mcp",
            "name": "sensors",
        }
    ],
    tools=[{"type": "mcp_toolset", "mcp_server_name": "sensors"}],
    betas=["mcp-client-2025-11-20"],
)
```

One value is enough; he does not send all three.